**Q: How do I get my Claude Motion animation out of Claude as a video file?**

Click "Export" and choose MP4, which downloads the animation. Claude Motion, in beta on Team and Enterprise plans, builds animations as code inside an artifact, and the MP4 export is how you save a copy as a file. If you made the animation earlier, you will find it in the **Artifacts** tab, where every animation you create is kept. Exporting is separate from sharing: to share an animation, you open it and click "Share" instead.